**Does a cut-off response include the half-written block?**

*I've always expected `content` to hold everything Claude generated up to the cutoff. We're now trying Resumable Messages on the Claude Messages API. Does that still hold?*

It doesn't. Resumable Messages, a beta feature that lets one turn span several requests, change what a cut-off response contains: the incomplete block is left out of `content`.

This matters for the manual continuation technique, in which you concatenate the text of each response, send it back as an `assistant` message and ask Claude to continue. Whatever was in the omitted block is absent from the string you build, so text can be lost. For requests that enable the feature, drop the stitching and follow the Resumable Messages procedure for resuming a turn.